**Empty read-only files in a project after using the Claude Code sandbox**

On Linux or WSL2, with Claude Code sandboxing enabled and filesystem isolation turned on, you may find an empty file you can't write to at a location such as `.claude/settings.local.json`. Such a 0-byte placeholder, at a path the sandbox blocks writes to, is called a mask file. Claude Code reports leftover ones through `/status` and `claude doctor`, under the wording `Sandbox mask files left behind at write-deny paths`, followed by the file paths.